**I like minimal manifests. A RuntimeClass only needs a name and a handler, so can I trim `scheduling` from the `runc` class for self-hosted Claude Managed Agents?**

Leave it in. Without the `scheduling` block, sandboxes can run beside your other workloads. That matters under `runc`, the standard container runtime, because agents' commands share the node's kernel, and a kernel flaw can give an agent control of every pod on that node. This is the block to keep in `runc.yaml`:

```yaml
scheduling:
  nodeSelector:
    cma.anthropic.com/sandbox-node: "true"
  tolerations:
    - key: cma.anthropic.com/sandbox-node
      operator: Equal
      value: "true"
      effect: NoSchedule
```

It directs sandbox pods to the nodes that you labeled and tainted for sandboxes alone.